# Which Compliance API activity type answers your question?

`GET /v1/compliance/activities` lists compliance activities, and its `activity_types[]` parameter filters them by type. The questions below each point to a type.

**What happened to a CMEK (customer-managed encryption key) external key config?**
Choose among four types, depending on the event: `org_external_key_created`, `org_external_key_updated`, `org_external_key_validated` or `org_external_key_deleted`. Request all four for a full history, and connect them through the tagged ID in `external_key_id`.

**Was our External Storage renamed?**
External Storage is a bucket that the organization owns and has registered. Use `org_external_storage_updated` and read its optional `updates` array. An entry whose `type` is `"display_name"` concerns the name, and the only other `type` value is `"unspecified"`. An entry is not proof of a rename, because the array includes fields that were set to the value they already had. A missing `previous_value` means the field had no value before, and a missing `current_value` means it has none after.

**Did the last workspace stop using the storage?**
Use `org_external_storage_draining`, not `org_external_storage_deleted`. Draining begins when the workspace update or archive that detached the storage leaves no workspace on it. From the moment that detach takes effect, nothing new is written to the bucket, while existing data remains until it expires. Deletion is a different activity, recorded when the organization deletes its External Storage.

**Which terms were accepted for using artifacts with the HIPAA configuration enabled?**
Use `org_hipaa_artifacts_terms_accepted`, which is recorded when an owner of the organization accepts those terms. `terms_version_label` gives a label such as "2026-10-02", and `terms_content_hash` gives the SHA-256 digest of the accepted terms in hex.